**Files API plus code execution for cheaper file handling**

The Files API paired with code execution is the Claude API cost lever for tables and PDFs that would otherwise sit in context. Images have a separate remedy, which is downscaling them to what the task needs. Code execution runs in a sandbox, and that sandbox only adds tokens when the task has nothing to extract or compute, so in that case it should be left out.